**Minimal Java snippet for sending a local document to Claude's file storage?** *Just the call and what comes back, please.*

With the Claude Java SDK 2.56.0 or later, the Files API sits under `client.files()` and needs no beta header. Build a `FileUploadParams` that points at the document and pass it to `upload`:

```java
import com.anthropic.models.files.FileMetadata;
import com.anthropic.models.files.FileUploadParams;
import java.nio.file.Paths;

FileMetadata meta = client.files().upload(
    FileUploadParams.builder()
        .file(Paths.get("/path/to/doc.pdf"))
        .build());

System.out.println(meta.id());
```

Here `client` is your existing SDK client. The return value is a `FileMetadata` object, and its `id()` identifies the uploaded file. That ID is the value you use later when a message needs to reference the document.